**My Java loop sleeps, checks `batch.processingStatus()`, and repeats forever. Shouldn't the `MessageBatch` object update itself when Claude finishes?**

It doesn't; the loop has to fetch the batch again. With the Message Batches API in the Java SDK, call `client.messages().batches().retrieve(batch.id())` on every pass and assign the result back to `batch`:

```java
while (!batch.processingStatus().equals(MessageBatch.ProcessingStatus.ENDED)) {
    Thread.sleep(60_000);
    batch = client.messages().batches().retrieve(batch.id());
}
System.out.println("Succeeded: " + batch.requestCounts().succeeded());
```

This example waits 60 seconds between checks. Make sure that the condition uses `equals`, because `processingStatus()` returns a class rather than a Java enum. After the loop exits, `batch.requestCounts().succeeded()` reports how many requests succeeded. Expect most batches to complete within 1 hour, with 24 hours as the maximum.